**A ledger for one Claude prompt edit: what goes in each column**

Any instruction added to a Claude API prompt can be booked as a two-column ledger. The measurements cited here come from representative benchmark evals, are not specific to one model version, and should be repeated on your own eval.

**Debit: the instruction's own tokens.** A standing directive is text that accompanies every request, so its tokens are paid for each time. Charge them at the real cache-adjusted price, the rate that reflects how much of the input is served from the prompt cache.

**Credit: the work it removes.** The big entries here are actions. A measured cost breakdown found that one more tool round added around a third of the per-case cost, which shows how much an avoided round can be worth.

**The rule.**

```text
net saving = cost of behavior removed - cache-adjusted cost of the directive's tokens
```

The edit is a cost win only when that figure is positive.

**A ledger that closed at zero.** One directive of 650 characters delivered precisely the behavior change predicted for it. Cost still came out tied, as the tokens it added to each request offset the saving.

**Keeping the debit in proportion.** That case does not make length the main cost driver. Extra text that triggered nothing was measured as nearly free when cached, and cost tracked the additional actions a prompt provoked. The debit column is often small, and the 650-character tie shows that it still has to be filled in.